# The APIKey object: identity and placement

When the Claude API's Disable API Key endpoint turns a key off, it responds with an `APIKey` object. The object has eleven fields: `type`, which is always `"api_key"`, together with `id`, `created_at`, `created_by`, `expires_at`, `key_type`, `name`, `partial_key_hint`, `principal`, `scope` and `status`. Three of them, `principal`, `scope` and `key_type`, describe whom the key represents and where it belongs.

A *principal* is the identity that a key acts as. The `principal` field takes one of two object shapes. For a User, its `type` is `"user_actor"` and it carries a `user_id`. For a Service Account, its `type` is `"service_account_actor"` and it carries a `service_account_id`. A key that is bound to no principal has `null` in this field.

The `scope` field records where the key belongs. A key that belongs to a single Workspace has the scope `{"type": "workspace", "workspace_id": "wrkspc_..."}`. The `workspace_id` is the real ID of that Workspace, and this holds for the organization's default Workspace too. A key without a Workspace has the scope `{"type": "organization"}`. Organization scope is limited to two kinds of key: Admin API keys and principal-bound keys.

The `key_type` field sorts keys into four types that line up with those two fields:

| `key_type` | Meaning |
|---|---|
| `"user"` | Acts as the user named in `principal` |
| `"service_account"` | Acts as the service account named in `principal` |
| `"legacy_workspace"` | Has a Workspace and no `principal` |
| `"legacy_admin"` | An Admin API key, with no Workspace and no `principal` |

A `"legacy_admin"` key therefore has organization scope and a `null` principal, while a `"legacy_workspace"` key has workspace scope and a `null` principal.